**Q: Has anyone at JetBrains said publicly why they brought Claude Agent into their IDEs? I'd like to hear it in their words.**

Denis Shiryaev, Group Product Manager at JetBrains, addressed this in Anthropic's case study on JetBrains. "Claude Code has earned broad recognition among professional developers," he said. Speaking of Claude Agent, the coding agent that JetBrains built on Anthropic's Claude Agent SDK, he added: "Developers can now use the power of Claude's agentic capabilities, the same ones that make Claude Code so effective, to accomplish high-value tasks directly inside Jetbrains." Shiryaev also said JetBrains was excited to make the agent natively available to its developers.